A transcript that stays stored until you delete it comes from a stateful session resource on Claude Platform. The Anthropic service that runs these sessions limits them to some workspaces in either of two situations: when Anthropic Human Review is off, or when the organization is under the beta Enterprise Frontier Safeguards zero data retention arrangement (EFS ZDR). Both behaviors describe Claude Managed Agents, which uses the `/v1/agents`, `/v1/sessions` and `/v1/environments` endpoints.